**`/.well-known/oauth-protected-resource` before adding a tunnel connector**

`/.well-known/oauth-protected-resource` is a document on your MCP server that contains `authorization_servers`. Inspect it before adding a Claude Enterprise tunnel connector when the OAuth authorization server is inside your network (or its source-IP allowlist blocks Anthropic) and has both a tunnel route and split metadata. `authorization_servers` has to list that route's hostname; otherwise sign-in can fail. Finding the hostname there means you continue with the standard add-connector steps. Not finding it means you edit the document.